**Having a model screen an agent's shell commands and network requests**

An application built on the Claude Agent SDK can have a classifier model check actions like shell commands and network requests ahead of execution. The classifier decides each action that comes under its review: the action is let through or it is stopped. This behavior belongs to the permission mode named `auto`, also known as auto mode. Not every model can run in it, because the mode has model and provider requirements.